**Seeing which steps Claude has finished**

Progress on a five-step job becomes visible when Claude's response contains the steps with boxes that get checked off along the way. An Agent Skill can supply that list itself, together with a line telling Claude to copy it:

````markdown
Copy this checklist and check off items as you complete them:

```
Task Progress:
- [ ] Step 1: Analyze the form (run analyze_form.py)
- [ ] Step 2: Create field mapping (edit fields.json)
- [ ] Step 3: Validate mapping (run validate_fields.py)
- [ ] Step 4: Fill the form (run fill_form.py)
- [ ] Step 5: Verify output (run verify_output.py)
```
````

Claude and the developer both use it to keep track. This is the workflow checklist, intended for particularly complex workflows.